When a Rust client for Claude Managed Agents (beta) handles tool calls strictly one after another, the cause is where the work runs. Code that executes a custom tool, or decides whether to approve a call, inside the body of the stream-reading loop must finish before another session event is read. That limit belongs to the inline pattern built on `while let Some(event) = stream.try_next().await?`.

```rust
while let Some(event) = stream.try_next().await? {
    match event {
        Event::AgentToolUse(call) if call.evaluated_permission == Some(Permission::Ask) => {
            confirm(&call.id, approve(&call.name, &call.input)).await?;
        }
        _ => {}
    }
}
```

`approve` and `confirm` are the application's own helpers, and `Event` and `Permission` are aliases for SDK types.